A ceramics maker has sold only at weekend markets. Now he wants a website and a short promotional video, and he has made neither before.

Two businesses under Creative content in Anthropic's "Powered by Claude" directory address these jobs. The directory is a curated list of businesses that use Claude. For the site, it lists Hostinger, a web hosting provider whose services include the AI-powered Hostinger Horizons. Hostinger's listing says its services are designed to make creating an online presence fast, affordable and accessible for individuals and businesses. For the video, the directory lists InVideo, an AI-powered video creation platform that helps users make professional videos quickly with AI-driven editing, templates and automated workflows.

He would look at Hostinger for getting online and at InVideo for producing the clip.